A consulting firm backfills its new records system with employees' past Claude desktop activity. The import omits conversations people recall from long ago, one record starts mid-task, and another has gaps. The developer suspects a pagination mistake.

These results match how the Compliance API lists local sessions for Claude Enterprise organizations. `GET /v1/compliance/apps/sessions/local` includes a session only if at least one of its Claude API calls was captured. A session that finished before capture began for the organization never appears. One that was in progress at that moment does appear, with `created_at` set to its first captured call, which may be later than its real beginning.

Being listed also does not guarantee complete content. Individual messages can be marked as unavailable, for instance when Anthropic's data-handling policies withhold them. The importer should record such messages as unavailable and avoid treating `created_at` as the moment the user began working.